**So I customized the scopes for our identity provider in Claude Desktop on 3P, and now people keep getting asked to log in again. We never switched the token type. What did I break?**

You probably left out `offline_access`. In the `inferenceIdpOidc` object (available since version 2.7032.0), `scopes` is a space-separated string. While it is unset, the browser sign-in requests:

```
openid profile email offline_access
```

Since you never changed `bearerTokenType`, you are on its default, `id_token`. In ID-token mode the app does not add `offline_access` to scopes that you set. Include it in your `scopes` value yourself, or users will sign in again each time the token expires.